Some refactors spread over more files than three reviewer threads can cover. For those, a lead agent in Claude Managed Agents (beta) can switch approach and start a workflow run (the dynamic workflows mechanism for many-piece work) that assigns every file to a reviewer. The switch needs no orchestration code in your client. It is a sentence of instruction, shown here beside the default it overrides, in the lead's `system` prompt (Python SDK):

```python
system="Make the change yourself. Then, in parallel, send the changed paths and invariants to three Concurrency reviewers and the module path and test command to Test writer. When the change touches more files than three reviewers can cover, start a workflow run that gives each file to a Concurrency reviewer instead."
```